**PENDING status and deletion in TRES Finance**

PENDING is the status in which a newly created TRES Finance rollup rule starts, before it activates on the next processing cycle. It is also the only status in which the rule can be deleted through the API. Once a rollup rule (a rule consolidating repetitive sub-transactions per day or month) is active, removing it requires TRES support, and the tres-rollup-rules skill for Claude Code directs the user there.